**Do preinstalled copies of Claude Code on our SSH hosts update themselves, and must they match the Claude Desktop release exactly?**

With `sshHostProgramsPreinstalled` on, the key that makes Claude Desktop run its remote server and Claude Code from `/usr/libexec/claude-desktop-ssh`, the app starts Claude Code with background updates turned off.

Version matching depends on the app. Claude Desktop 19.39161.1 or later also accepts older copies of the two programs. Earlier releases require exactly one version of each program. A Linux host that has no version the app accepts is refused, so check which Claude Desktop release your devices run before choosing what to install.